Eight runtime DLLs make up the shortest of the three Microsoft VC++ (Visual C++) lists for Zoom Meeting SDK apps on Windows: `msvcp140.dll`, `msvcp140_1.dll`, `msvcp140_2.dll`, `msvcp140_atomic_wait.dll`, `msvcp140_codecvt_ids.dll`, `vccorlib140.dll`, `vcruntime140.dll` and `concrt140.dll`. They are copied after the `bin/aomhost` directory has been removed. The Zoom plugin's deployment guide in Anthropic's knowledge-work-plugins repository assigns this list to the ARM64 architecture.